`inferenceIdpOidc` is a Claude Code settings key that has developers sign in to their organization's LLM gateway with their company accounts. Its value is an object, and it works in Claude Code v2.1.347 or later. It is a managed setting, so the organization deploys it on each machine. The key is unset by default, and while it is unset, developers authenticate to the gateway with a gateway credential instead of a company account.